An engineering manager reads her company's new competitor comparison and winces. The "us" column claims "effortless reporting," a phrase lifted from the homepage, while she knows exactly which reports exist and which are only designed.

The cause is where that column came from. In a competitive teardown with Claude Cowork, your own column of the feature and positioning matrix should rest on internal sources, not your website. Telling Claude to use "our docs and Figma" makes the column reflect what the team has actually built and designed, not what marketing says publicly. In practice, she puts the product overview doc in the working folder that Claude reads from, adds a connector for each tool she wants Claude to use, and names those internal sources in the prompt. The competitors' side still comes from browsing their product, docs, changelog, pricing page and recent reviews.